**Decision guide: MCP client, MCP server, or both?**

The Model Context Protocol (MCP) has two sides, a client and a server, which communicate with each other. A developer starting real work with MCP typically implements one of them, not both. The choice follows from the goal.

*You have a service and want other developers to use it.* Build an MCP server. The server is the means of exposing your service to those developers.

*You want to use MCP servers that already exist.* Build an MCP client. The client is the component that connects to existing servers.

*You want to learn how the two sides talk.* This is the case where writing both makes sense. Claude Academy's course "Building with the Claude API" does exactly that with a CLI-based chatbot, a program that lets users work with a collection of documents from the command line. The project pairs an MCP client with a custom MCP server, and the two exchange messages in both directions. Responsibilities are split cleanly: the client looks after the user's side of the conversation, while the server takes charge of operations on the documents.

The chatbot's two-sided structure should not be read as a template for production work. Both components are built there purely for educational purposes, so that a learner can understand how they communicate and cooperate. After the course, a developer with a service to share would usually write only the server, and a developer who wants to connect to servers made by others would usually write only the client.